**Code review: forwarding caller data into `extra_body` in Ruby**

A pull request adds this method to an application that uses the Anthropic Ruby SDK to call the Claude API. The `caller_options` hash arrives from end users.

```ruby
def ask(text, caller_options)
  anthropic = Anthropic::Client.new
  anthropic.messages.create(
    max_tokens: 1024,
    messages: [{role: "user", content: text}],
    model: :"claude-opus-5-6",
    request_options: {extra_body: caller_options}
  )
end
```

**Blocking: untrusted input reaches an override.** `extra_body` is one of three request options, along with `extra_query` and `extra_headers`, that send additional or undocumented parameters to any endpoint. Each of them replaces a documented parameter that shares its name. A user who supplies a `max_tokens` key would override the 1024 that the method sets. For security reasons these options are meant for trusted data only, so the application should choose both the key and the value.

**Change requested: the client is rebuilt on every call.** Each `Anthropic::Client` brings its own HTTP connection pool, 99 connections by default. Most applications should construct the client once and reuse it.

The revised version, in which `my_body_parameter` stands for the undocumented field being sent:

```ruby
ANTHROPIC = Anthropic::Client.new

def ask(text)
  ANTHROPIC.messages.create(
    max_tokens: 1024,
    messages: [{role: "user", content: text}],
    model: :"claude-opus-5-6",
    request_options: {extra_body: {my_body_parameter: "example"}}
  )
end
```

**Note for later.** If the response carries a property that the SDK doesn't document, the caller can read it from the returned object as `message[:my_undocumented_property]`.